`spend_summary` is a field on spend limit increase requests in the Claude Enterprise Spend Limits API. On a `pending` request, it normally holds live data: the member's current effective spend limit (the limit that actually applies to them) and their period-to-date spend. An admin can consult it while deciding. The field might be `null` on a pending request if it could not be computed, and it is `null` on requests whose status is `approved` or `denied`.